**`states.setdefault` for tool confirmations (Managed Agents, Python)**

`states.setdefault(event.tool_use_id, event.result)` is how the Python reference custom tool loop for Claude Managed Agents stores an approval decision. `states` is a dict from tool call ID to state, and `setdefault` writes only when no entry exists. The first processed `user.tool_confirmation` event for a call therefore fixes the result, and subsequent confirmations leave it unchanged. The loop uses the beta sessions API and needs Python 3.11+ and `anthropic` 2.19.0+.

```python
match event.type:
    case "user.tool_confirmation":
        states.setdefault(event.tool_use_id, event.result)
```